When a tool misbehaves, Lena, the office manager at an architecture practice, usually disconnects it and connects it again. She is an Owner of the firm's Claude organization and is about to try the same trick with the AI assistant in Slack, which has months of remembered context and recurring jobs in project channels.

With Claude Tag, that habit is destructive. The link between a Slack workspace and a Claude organization is called the pairing, and revoking it deletes the workspace's Claude data, including its memory, channel configurations, sessions, and the routines set up in its channels. The deletion can't be undone. Revoking is the fix when a workspace is paired to the wrong Claude organization, such as a trial one, and has to be paired to the right one. Before revoking, Lena should confirm which organization the workspace is paired to.